**Q: Can Claude plus Owkin test whether a histology marker relates to patient outcomes?**

Yes. The Owkin connector lets Claude assess the prognostic value of H&E based markers using Owkin's Pathology Explorer. It does so through survival analysis on a cohort, with patients split according to a feature, for instance the density of a particular cell type or a spatial score. That gives you a way to test a clinical hypothesis by asking a question such as:

```
Is the density of plasmocytes associated with overall survival in bladder carcinoma?
```

In this example plasmocyte density is the marker and overall survival is the outcome. The integration is meant for Research Use Only.